A design agency's original server, the one that first connected Claude to its asset library, is failing. A second Docker Compose machine added later will stay, but it only holds copies of the first machine's certificate.

In a Claude Enterprise MCP tunnel, an added host uses the first host's server certificate and certificate authority (CA). When setup issues the certificate, only the first host renews it. So when you remove a first host and keep added hosts that use its certificate, make one added host the new first host:

1. Copy everything in `data/` except `connect-token` from the first host, with the same owner and mode.
2. Delete any transfer copy, but keep your backup of `data/`.
3. Move the daily renewal to that host.
4. Create both containers again there.

Skip this move in any other kind of removal.